A house painter is quoting an old building where the siding may be in worse shape than it looks. She wants to hear honestly how risky the job is, but she doesn't want her customer reading alarming language in the bid.

The gotchas file of the proposal-builder skill, part of Anthropic's Small Business plugin, keeps those two needs in two separate places. The proposal itself carries assumptions written in neutral, customer-appropriate language. The chat message from Claude to the owner says bluntly what is actually worrying. The file's reasoning is that the owner needs the honest read while the customer needs the proposal, and mixing them either alarms the customer or hides the risk from the owner. The specific mistake it warns against is softening a risk into the proposal's assumptions section and then saying nothing about it directly to the owner.